**Q: In commerce-agents, `scheduled-digest/` sits under `merchant-agent/managed-agents`, so I assumed it runs on the Managed Agents API like the rest of that folder. Correct?**

It doesn't, despite its location. In the anthropics/commerce-agents repository, `scheduled-digest/` is a headless digest run on the Messages API runtime. It is meant to be started by a job scheduler. The hosted merchant agent in that directory is defined elsewhere, by the manifest `merchant-agent/agent.yaml` and the system prompt `merchant-agent/system.md`, and for that agent the Managed Agents platform runs the loop and holds the session.